**Which log events show that someone changed our organization's Claude Mobile app restriction? Can I also see who tried to get in while blocked?**

On Enterprise plans, changes to the organization-level Mobile app restriction setting are recorded in two places. In the audit logs, look for these events:

- `org_public_mobile_apps_enabled`
- `org_public_mobile_apps_disabled`
- `org_managed_mobile_apps_enabled`
- `org_managed_mobile_apps_disabled`

In the Compliance API, the change appears as `claude_organization_settings_updated`.

You can't see who tried to get in, because individual blocked attempts aren't logged.